The `modernize-transform` command in Anthropic's Code Modernization plugin limits where Claude may run the old system to record baselines of its behavior. Two places are allowed: the legacy code running on the local machine, or a test environment that the person named. Claude is told never to call a production or third-party service, register an account, or send or change real data for a baseline unless the person approved that exact target in the plan. The plan has to say which calls are made and which of them write.